A publisher on beehiiv may want a website whose appearance is distinctive and suits the newsletter's subject, audience and voice. One route starts with a plan covering the palette and the type, which the publisher reviews, and the resulting look is applied to the draft. The Beehiiv plugin, listed in the Claude marketplace, offers this under the name design-website.